Two complaints reach the developer of a genealogy app. Hobbyists who return after three weeks find their family-tree drafts gone, and the agent's environment shuts down whenever someone pauses to read an old census page.

These are separate timers in a Docker Compose stack for self-hosted Claude Managed Agents, and both are set in `.env`.

`CMA_SANDBOX_WORKSPACE_KEEP` governs the files: it sets how long an idle session keeps its volume. It takes days or hours, such as `30d` or `12h`. A month covers the three-week gap:

```bash
CMA_SANDBOX_WORKSPACE_KEEP=30d
```

`CMA_SANDBOX_MAX_IDLE` governs the sandbox itself: it sets how long a sandbox keeps running after a turn, and it defaults to 1 minute. Raising it keeps the sandbox up through longer pauses. A stopped sandbox doesn't lose the drafts, because the next one finds the same files while the volume exists.